**Shutting down tool execution when the conversation loop ends**

A developer of a recipe-costing service has two pieces of Go code working on one agent session. One reads the agent's events, and the other executes a price-lookup function on request. The second should stop once the first is done, without a home-made signalling channel.

With the Claude Managed Agents session tool runner in the Go SDK (beta), which runs allowed custom tool calls, a cancellable context links the two:

```go
runCtx, stop := context.WithCancel(ctx)
go func() {
    defer stop()
    followSession(runCtx)
}()

runner := client.Beta.Sessions.Events.NewToolRunner(runCtx, session.ID, anthropic.SessionToolRunnerOptions{
    Tools: []anthropic.BetaTool{lookupPrice},
})
defer runner.Close()
```

`followSession` is the event loop the developer writes, and `lookupPrice` is the service's tool. Both the loop and the runner receive `runCtx`. When `followSession` returns, the deferred `stop()` cancels that context and the runner stops.